# Questions administrators ask about the Microsoft 365 connector

These answers concern the Microsoft 365 connector for Claude Desktop, which is set up on the **Microsoft 365** card of the Claude for Government Config page.

**Do we need to open an Anthropic host for its Microsoft 365 calls?**
No. Each member's device contacts Microsoft itself, so what devices need is outbound HTTPS to the Microsoft Entra sign-in host and the Microsoft Graph host for your cloud.

**What can Claude do if we accept the initial selections?**
It can read mail, calendar, files, sites, Teams chat and online meetings, and it can't write. The **Access** picker, which lists the Microsoft Graph permissions requested at sign-in, opens with eight Default entries selected: `Mail.Read`, `Mail.Read.Shared`, `Calendars.Read`, `Calendars.Read.Shared`, `Files.Read.All`, `Sites.Read.All`, `Chat.Read` and `OnlineMeetings.Read`.

**How does Claude get a write action, and can only some people have it?**
An action appears in Claude Desktop only after its permission is selected under **Access**. For different write permissions per group, set the card at the group scope.

**Why can't Claude create a sharing link?**
**Sharing links** is one of two **Optional tools**, alongside **SharePoint lists and page publishing**, and both start switched off. They need Claude Desktop 19.9903.0 or later, and any of these tools that makes changes needs a write permission in addition.

**How do we remove the connector?**
Empty both ID fields, **Tenant ID** and **Client ID**, and save. Repeat this at every level where the card is set. A running copy of Claude Desktop retains the connector until it relaunches.